**No one-call shortcut for the final message in Java**

Looking for a single method that returns Claude's last reply after tool use? The Python, C#, Go and PHP SDKs from Anthropic each have one on their beta tool runner, but Java doesn't offer an `until_done()` equivalent. A for-each loop fills the gap. Declare a `BetaMessage`, reassign it on every iteration, and read it when the loop ends. The object being iterated, `runner`, is a `BetaToolRunner` from `client.beta().messages().toolRunner(...)`.

```java
BetaMessage finalMessage = null;
for (BetaMessage message : runner) {
    finalMessage = message;
}
for (BetaContentBlock block : finalMessage.content()) {
    block.text().ifPresent(textBlock -> IO.println(textBlock.text()));
}
```